What a lesson package says and how it looks are governed by separate files in the lesson-planning skill that Anthropic includes with Claude for Teachers. Visual presentation depends on the path, which uses `rendering/claude-artifact.md` or `rendering/docx.md`. Content is fixed by mandatory rules that apply whichever path is taken and that are read in at Step 5, ahead of any document being produced. Those content rules make up the output contract, `references/output.md`, of `k12-lesson-plan-creation`, published in the GitHub repository anthropics/k12-teacher-skills.